Text is not the only content worth printing from a streamed Claude tool loop, since events from the beta tool runner also carry partial input JSON. Ruby code tells the two apart by event class, as shown below. Go code switches on the delta's type instead, reading `.Text` from `anthropic.BetaTextDelta` and `.PartialJSON` from `anthropic.BetaInputJSONDelta`.

```ruby
runner.each_streaming do |stream|
  stream.each do |event|
    case event
    when Anthropic::Streaming::TextEvent
      print event.text
    when Anthropic::Streaming::InputJsonEvent
      print event.partial_json
    end
  end
  puts
end
```